Two colleagues start Claude Code with the same command:

```bash
CLAUDE_CODE_SESSIONEND_HOOKS_TIMEOUT_MS=5000 claude
```

Ingrid's three-second backup script completes when she exits. Sam's identical script dies halfway. Sam hasn't updated Claude Code in a while.

The version explains it. The script is a `SessionEnd` hook, a handler that runs when a session ends, and it has no `timeout` in its configuration. Before Claude Code v2.1.268, `CLAUDE_CODE_SESSIONEND_HOOKS_TIMEOUT_MS` raised only the overall budget for these hooks, and a hook without its own `timeout` was still canceled after 1.5 seconds. From v2.1.268, the value, given in milliseconds, also becomes the timeout for each such hook, so Ingrid's script gets 5 seconds. Updating to v2.1.268 or later gives Sam the same behavior.